A viewport of `(1280, 720)` can be set from the shell as plain text when running the computer-use-best-practices agent from Anthropic's claude-quickstarts repository:

```bash
CU_BROWSER_VIEWPORT=1280x720 python -m computer_use "..."
```

Booleans, integers and empty optional ints are written as text too: `"true"` yields `True`, `"80"` yields `80`, and `"none"` yields `None` where the field is an optional int. This works because the quickstart coerces string configuration values to the declared type of the matching `Config` field.